**Same tier, lower token limits**

At every tier, the token limits for Claude Fable 5.2 are lower than those for Claude Opus 5, and the two models don't share a rate limit. Knowing your Claude Opus 5 limits therefore doesn't tell you your limits on the newer model, so look up your rate limits before production traffic moves. The switch itself is a model ID update in the Messages API request, shown here in Python:

```python
model = "claude-fable-5-2"  # replaces "claude-opus-5"
```